# The Fixed Shape of a Business Pulse Report

Anthropic's Small Business plugin, published in the `anthropics/knowledge-work-plugins` repository on GitHub, contains a skill called business-pulse. Its reference file, `output_template.md`, defines the exact structure that every Business Pulse report has to follow. Two rules govern that structure. The parts of the report may not be reordered, and a part may be dropped only when its connector (the link to the outside tool that supplies its data) returned no data. An empty header is never left behind.

A report begins with a dated title and a single overall verdict, shown as a green, yellow or red marker followed by a one-line summary. In the template, text in double braces is a placeholder to be replaced with a computed value:

```markdown
# Business Pulse — {{Day, Month Date, Year}}

**Overall: {{🟢|🟡|🔴}} {{one-line status, e.g. "Cash healthy, one overdue invoice needs attention."}}}**
```

Eight parts follow, always in this sequence:

1. TL;DR
2. Cash & Finance
3. Revenue & Sales
4. Pipeline
5. This Week
6. Watch List
7. #1 Priority
8. Appendix

The TL;DR holds three facts, each backed by a number, ranked from most important to third most important. The template's sample for the top slot reads "Cash balance USD 84k, down USD 6k WoW — two large vendor payments cleared." (WoW means week over week.)

Color status also appears below the headline. Cash & Finance, Revenue & Sales and Pipeline each carry a green, yellow or red marker in their own heading, as in this line:

```markdown
## 📈 Revenue & Sales — {{🟢|🟡|🔴}}
```